**The `broker` value of `inferenceVertexWorkforceAuthFlow`**

`broker` is the non-default value of `inferenceVertexWorkforceAuthFlow` (since 1.25927.0) in Claude Desktop on 3P with Google Cloud's Agent Platform (formerly Vertex AI). It runs Workforce Identity sign-in through Web Account Manager on Windows or Company Portal on macOS, and it can satisfy Conditional Access device and token-protection policies. Linux is not supported. The identity provider must be Microsoft Entra ID, and the `issuer` attribute in `inferenceVertexWorkforceOidc` must have this form:

```
https://login.microsoftonline.com/{tenant-id}/v2.0
```